Dev opened a HubSpot account last week for his bike-fitting studio and asks Claude to rank his leads. The pull comes back with nothing at all.

Anthropic's small-business plugin covers this in the lead-triage skill's empty portal check. If the pull returns zero contacts of any lifecycle stage, the portal (the HubSpot account) is empty rather than filtered wrong. The skill tells Claude to say so in one line, to offer HubSpot's own setup (`manage_onboarding`, action `SET_GOAL`) or the "No HubSpot?" path of scoring a CSV export or pasted list, and not to diagnose lifecycle stages on a portal with nothing in it.

The contact count is the test. HubSpot's `get_user_details` returns an `onboarded` flag, but a portal can report `onboarded: false` while holding hundreds of contacts, so the flag alone never decides whether the portal is empty.